A maintainer of an internal developer portal spots that the coding agent remembers the wrong indentation rule. She wants to correct it from a script, but only if nobody has changed the text since she looked at it.

The rule is a memory in a Claude Managed Agents memory store, a set of text files that persists across sessions (public beta). A conditional update covers this: read the memory, then pass its hash back in the `precondition` argument of `memories.update`. In the Python SDK:

```python
mem = client.beta.memory_stores.memories.retrieve(memory_id, memory_store_id=store.id)

client.beta.memory_stores.memories.update(
    mem.id,
    memory_store_id=store.id,
    content="CORRECTED: Always use 2-space indentation.",
    precondition={"type": "content_sha256", "content_sha256": mem.content_sha256},
)
```

The string `content_sha256` appears twice: as the precondition's `type` and as the key holding the hash. The hash is that of the previously read content, not the replacement text.